The create-cowork-plugin skill belongs to the cowork-plugin-management plugin in Anthropic's knowledge-work-plugins GitHub repository, and it guides a user through building a new Claude Cowork plugin from scratch. One of its best practices is "Start small": begin with the minimum viable set of components, where components are the skills, agents, hooks and MCP server integrations that a plugin can bundle. The skill gives its reasoning in one sentence: "A plugin with one well-crafted skill is more useful than one with five half-baked components."